**How Canva brought Claude to its workforce**

Canva is a design and collaboration platform based in the Asia Pacific region, with over 5,000 employees. According to Anthropic's customer story about the company, Canva gave its teams Claude for Work, which the story lists under the Enterprise plan. Rapid demand and widespread adoption followed, among employees ranging from engineers to product managers.

The rollout grew out of a broader effort. In mid-2024 Canva began formalizing and expanding its AI assistant tooling, and it handled this differently from a traditional technology rollout. The philosophy was top-down and came from the company's founders, whose aim was to empower the workforce through familiarity with the technology. Samantha Garrett, who heads Canva's internal AI Solutions team within the IT Department, described the task as giving the team "the space and time to test, learn and discover what good prompting looks like."

That aim shaped the choice of tools. Canva deliberately avoided locking in a single AI vendor and instead assembled an ecosystem of AI tools for employees. Garrett gave the reasoning: "We knew there would be rapid developments in different tools that would benefit different groups. We wanted to provide room for experimentation."

Claude was therefore one option among several, and many employees made it their go-to tool. Demand for Claude licenses quickly outpaced supply. Speaking for the customer story, Garrett called Claude "an extremely popular choice over the last six months" and recalled, "We had people begging for Claude accounts—literally."